**Q: Do I have to choose between telling Claude what the output should look like and telling it what steps to take? I assumed it was one or the other.**

No, professional prompts for Claude often contain both, because they do different jobs. Output quality guidelines control the format and content of the response. Process steps have Claude think through the problem thoroughly before responding.

In a short story prompt, for instance, guidelines could require under 1,000 words and at least one supporting character, while steps ask Claude to brainstorm three talents, pick the most interesting, and outline a pivotal scene. Using the two together gives you consistency in your results, plus confidence that Claude considered all the important factors in reaching its conclusion.